"It's allowed now," the Owner's message says, but Yuki's running Claude Code cloud session still can't fetch her dependencies. Her organization has the unified HIPAA configuration applied, and she works in her personal **Default** environment.

The last step is hers. After an Owner turns on **Allow network egress** at **Organization settings > Capabilities** and allows the domains, the developer opens her environment's dialog and selects **Limited** in the **Network access** selector, which stays active under this configuration. Yuki then saves and starts a new session.

Choosing **Full** is no shortcut, because **Full** can't be saved with the unified HIPAA configuration applied. One more case needs the Owner again: if Yuki stores a network secret in the environment, an Owner still has to allow that secret's host before sessions can reach it.